**`<host> is on the declared network <block>, which Claude Code checks over a direct connection, not through an HTTP proxy`**

This `/login` error in Claude Code appears when `HTTPS_PROXY` or `HTTP_PROXY` applies to a Claude apps gateway that sits on a block declared in the `gatewayInternalNetworks` managed setting. Such a gateway is verified over a direct connection. The message names a `NO_PROXY` entry, and sign-in keeps failing until that entry is added on the developer's machine.